When a model thinks before answering, its earliest token may be a thinking token and not yet answer text. To approximate the wait, start with when an agent task's opening call produced any token, thinking included, and add that call's thinking tokens divided by its output speed. The result is what the Claude Cookbook's Claude API latency eval reports as time to the first visible token. For the whole task, the eval sums how long each call took to finish, a per-call measure known as time to last token, or TTLT.